JAKALA set several frontier models one identical assignment: a full week's media-performance analysis for a luxury cruise client, handled end-to-end, including tool calls into JAKALA's geo-intelligence engine. Anthropic's case study reports that only Claude's output cleared JAKALA's senior strategy directors without revisions. Amedeo Guffanti of JAKALA called that the signal that the company was talking about "a colleague" and no longer a generative tool. The Claude version tested is not specified; JAKALA's production agents ran on Claude Opus 4.6, Claude Sonnet 4.6, and Claude Haiku 4.5.